The change ticket for a ski-lift manufacturer's internal spec-search agent says "own encryption key live at 2 p.m.," the same time that the admin plans to click save. The agent's workspace has been answering engineers for months.

The ticket promises too much. With Enterprise Frontier Safeguards (EFS), a Claude Platform beta, a customer-managed key (one created in your own key management service and registered with Anthropic) attached to a workspace that already serves traffic can take up to a day after saving to take effect. The ticket should allow for that day.

Its rollback field needs an edit too. Selecting the key under **Encryption key** on the Claude Console's Data retention page is permanent, and a key turns off some features. The admin should check what changes with a key, and whether the agent depends on any of it, before saving.